**Q: I'm new to Zoom integrations and keep seeing permission strings of different lengths. Are there different kinds?**

There are two kinds. The OAuth skill of the partner-built Zoom plugin, published in Anthropic's knowledge-work-plugins GitHub repository, explains that Zoom OAuth uses scopes, the permission strings attached to an app's access, to limit what the app can do through the API. Those scopes come in two types:

- Classic scopes, such as `meeting:write:admin`.
- Granular scopes, such as `meeting:write:meeting:admin`, which carry an extra segment naming the specific type of data.

The skill lists both types as active, with Granular being the newer of the two. The shorter strings you have seen are most likely Classic and the four-part ones Granular.